Nadia moves between a Linux workstation and a Windows laptop. When she clicks her team's links that start Claude Code, she cannot predict which terminal program will appear, and on Linux she would like to choose it.

These are Claude Code deep links, `claude-cli://` URLs whose handler launches Claude Code in a detected terminal emulator. Each platform follows a fixed order.

On Linux, the handler first honors the `$TERMINAL` environment variable. Next it tries `x-terminal-emulator`, and after that a list of common emulators. Nadia can therefore set `$TERMINAL` to her preferred emulator, since that variable comes first.

On Windows, the handler prefers Windows Terminal, then PowerShell, then `cmd.exe`. If her laptop has Windows Terminal, that is the handler's first choice for the session.